**Q: Everything at our company happens in Slack. Why would I bother connecting Google Drive and Gmail for a Claude news digest?**

The tools hold different kinds of information. When Google Drive documents are combined with Gmail and Slack discussions, Claude has both formal and informal material to draw on, which gives a company digest complete coverage. All three are part of the required setup for a company newsletter in Claude, and you enable them in Settings > Connectors. You can also go beyond those three: if company information that you want in the digest lives somewhere else, add that source as well, and Claude gets a more complete view.